The first slide's image does not have the same filename in every deck. With 100 or more pages it is `slide-001.jpg`, with 10-99 pages it is `slide-01.jpg`, and below 10 pages it is `slide-1.jpg`. The pptx skill in Anthropic's anthropics/skills repository attributes this to zero-padding by page count in `pdftoppm`, the tool it uses to turn a deck's PDF into JPEG files.